**My Claude Design project won't move to Claude, but the review doesn't flag any files. What else could block it?**

Several things besides files can stop a move from standalone Claude Design (claude.ai/design). Artifacts, Design or Design systems may be off for your organization or missing from your role; ask an organization owner. Billing may need attention: fix it yourself on Pro or Max and restart the move, or ask an owner on Team or Enterprise. Another move may already be running, so wait for it to finish and check whether the project is already in Claude before you start again. Empty projects don't move at all. When nothing listed is fixable, click "Download project" to keep a copy of its files, then report the problem to Anthropic.